A security reviewer scanning open-source dependencies for her company finds a private key sitting in plain view in a public repository. She wants to know whether she is looking at a leaked secret. The repository is anthropics/sandbox-runtime, home of the Anthropic Sandbox Runtime (`srt`), and the files are `ca.crt` and `ca.key` in `test/fixtures/tls-terminate/`.

The key is there on purpose. The two files form the tlsTerminate test fixture CA, a self-signed certificate authority (a certificate that can issue other certificates) meant for testing only. It is used by `test/sandbox/mitm-ca.test.ts`. The README in that folder states that the private key is intentionally committed and is never used outside the test suite.

The same README adds a warning that belongs in her report: this key "must never be trusted by anything."